**Q: I copied my API token into the config for an MCP server in Claude Code, and I've compared it character by character with the original. It looks identical, yet the server keeps rejecting it. What am I missing?**

Possibly something invisible. Hidden whitespace at the start or end of a value is a common cause of authentication failures after pasting a token. Claude Code checks for this: it flags MCP config values that have leading or trailing whitespace, and the warning appears in the output of this shell command:

```bash
claude mcp list
```

Read the warnings there whenever the failure detail for a server points to a credential or a URL. If a value is flagged, remove the extra whitespace from it.